Before recommending a tool to her developers, Marisol, a design lead at a travel company, wants to know what kind of output it claims to deliver. She cares about type, color and motion, and about whether the result is code her team could ship.

Anthropic's Frontend Design plugin states its aims in its README in the `claude-plugins-official` repository. It says the plugin creates production-ready code with four qualities. The first is bold aesthetic choices. The second is distinctive typography and color palettes, which covers her concern about type and color. The third, high-impact animations and visual details, covers motion. The fourth is context-aware implementation. These four points are the README's own description of the plugin, so Marisol can use them as a checklist when she reviews what Claude produces for her team's pages.